A wholesale bakery's Rails app asks Claude to build a weekly ingredient-order spreadsheet. To get it out, the developer has Claude print the whole file as text and then rebuilds it with string parsing, which breaks on odd characters.

The parsing can go. When the code execution tool (Claude's sandbox for running commands and writing files) creates a file in the Files API, the app can download that file directly. In the Anthropic Ruby SDK the method is `client.files.download()`. The Python and TypeScript SDKs use the same spelling, `client.files.download()`, so a helper script in either language looks familiar. From a terminal, the CLI command is `ant files download`. All of these correspond to `GET /v1/files/{file_id}/content`.

The download needn't happen right away, because the file persists in the Files API until it is deleted.